A company that wants new patent claims written should turn to prosecution counsel, and one that wants to know its damages exposure should turn to an expert in damages modeling. Neither task is part of a first look at potentially blocking patents as Anthropic's claude-for-legal repository defines it. Claim drafting lies outside the whole ip-legal plugin, and both activities appear on the list of things that its `/ip-legal:fto-triage` skill does not do.